Something went sideways in an agent run for a photo printing service, and the engineer on duty has only a session ID from the Go logs. Claude Platform has a trace page for each Managed Agents session, and its address is built from that ID:

`https://platform.claude.com/workspaces/default/agents/sessions/<session ID>`

The `default` segment applies when the API key is in the Default workspace. The printing service keeps its key in another workspace, so the engineer replaces `default` with that workspace's ID. To spare the next person the assembly, the launch code can print the whole address right after `client.Beta.Sessions.New` in the Go SDK returns the session:

```go
workspace := "default" // use the workspace ID if the API key is not in the Default workspace
fmt.Printf("Trace: https://platform.claude.com/workspaces/%s/agents/sessions/%s\n", workspace, session.ID)
```